**Recovering from a cloud environments service error in Claude Code**

*Question:* Tried to create a cloud session from the Claude Code CLI and got `The cloud environments service returned a response in an unexpected format (HTTP 200 with a non-JSON body)`. Is the bad response stuck now?

*Answer:* No. Retry the action, because Claude Code requests your cloud environments list again each time. The error means Claude Code couldn't read the server's answer to that request, and it is usually temporary. The same advice covers the empty-response variant (`HTTP 200 with no body`) and the one about a missing usable environments list. If the message keeps appearing, check status.claude.com for active incidents.